Before signing up her data team for an exercise on restructuring agents, a platform lead asks whether she must first connect it to a live data service. For Anthropic's StockPilot workshop (Code with Claude 2026) she does not. The workshop calls MCP "the production data-access pattern", but its own data is CSV files uploaded to the sandbox of Claude Managed Agents (CMA), the service the agent runs on. It sums up the trade as "same lesson, simpler plumbing." Her team's effort goes into decomposing StockPilot, an inventory agent, with three means: Skills (instructions the agent reads on demand), code execution, and one well-placed subagent (a separate agent with its own context window and goal). After each change the team runs the workshop's evals and watches which tasks flip.